The `/claude-api hillclimb` workflow, which improves a Claude-powered app in rounds against a fixed eval, is not limited to one kind of goal. Its usual target is a higher quality score. Just as often, though, the target is a reduction in cost or in latency, on the condition that quality holds. In each case the method is the same loop of running the eval, reading failures, changing the codebase and measuring again.